**Q: I'm writing one update helper for Zoom webinar polls and surveys. Both use PATCH, I think?**

Only the survey does. The Zoom Meetings API updates a webinar poll with PUT (`webinarPollUpdate`) and a webinar survey with PATCH (`webinarSurveyUpdate`), so your helper has to handle both methods:

```
PUT   /webinars/{webinarId}/polls/{pollId}
PATCH /webinars/{webinarId}/survey
```

The paths are shaped differently as well, according to the Zoom plugin's reference in Anthropic's knowledge-work-plugins repository. Polls are listed with GET (`webinarPolls`) and created with POST (`webinarPollCreate`) at `/webinars/{webinarId}/polls`, and an individual poll is fetched with GET or deleted with DELETE at the `{pollId}` path. The survey path has no survey ID, and it also accepts GET to fetch the survey and DELETE to delete it.